**How the code knows whether to continue**

Marcus is building a recipe helper that checks a pantry list. To tell whether Claude has finished, his script searches the reply for words like "done" or "finally", and it often guesses wrong.

The Claude API already reports this. An agent loop, meaning code that calls Claude repeatedly and runs the tools it requests, should switch on the response's `stop_reason`. With `tool_use`, it runs the requested tools and loops again. With `end_turn`, Claude is done, so it prints the final text and stops. Any other value, such as `max_tokens` or `refusal`, must also end the loop.

With the Anthropic Python SDK, the branches inside `while True:` look like this:

```python
if response.stop_reason == "end_turn":
    # print the final text
    break
elif response.stop_reason == "tool_use":
    # run the tools, append the results to messages, loop again
    ...
else:
    print(f"Stopped early: {response.stop_reason}")
    break
```